The `code-migration` skill of the Claude Code Migration Kit tells Claude to read two files before acting: `[kit path]/README.md`, which defines the process, and `[kit path]/CLAUDE.md`, which defines the standing rules. The placeholder `[kit path]` is set when the skill is installed. The skill states that the standing rules override convenience and lists four: queues live on disk, sign-off gates end workflows, the rulebook is read-only inside loops, and reviewers are adversarial and separate.